Suppose a user has been dictating prompts in English in Claude for iOS or Android and now wants to speak German, one of the languages supported in beta. The switch starts with tapping their initials in the upper right corner of the app. The option to select there, which provides a dropdown of languages to pick from, is "Speech Input Language."